Skills and plugins stored on a member's computer behave differently by surface in a Claude Enterprise organization that has applied the HIPAA configuration, the setting that brings local Claude Code and Cowork sessions under Anthropic's Business Associate Agreement (BAA). In the Claude Code terminal and the Code tab of Claude Desktop, they are available unless managed settings turn them off. In Cowork, they are off until an Owner turns on **Skills** in the "Policy" tab of **Organization settings > Plugins & skills**. On every surface, the BAA does not cover them.